Yusuf feeds long tender documents to Claude and wants plenty of room for reasoning, so his habit is to raise the output limit without checking how large the prompt already is.

On the Claude API with extended thinking, the two numbers are linked: input tokens plus `max_tokens` must fit in the model's context window. Thinking tokens count toward `max_tokens`, so that limit needs headroom for both reasoning and answer. With Claude Sonnet 5.5 and the Anthropic Python SDK, he can compute the total before sending:

```python
import anthropic

client = anthropic.Anthropic()
messages = [{"role": "user", "content": "Compare these tender terms: ..."}]
max_tokens = 16000

input_tokens = client.messages.count_tokens(
    model="claude-sonnet-5-5", messages=messages
).input_tokens
print(input_tokens + max_tokens)
```

The Claude Cookbook does this sum with a 102-token puzzle prompt and `max_tokens` of 16000, giving 16102. Yusuf compares his own printed total with the context window.